**Q: I came across the Excel Demo in Anthropic's agent demos. Could I deploy it for our whole finance team?**

No. The Excel Demo, found in the `excel-demo` folder of Anthropic's Claude Agent SDK demos repository, is intended for local development only. Anthropic warns that it should not be deployed to production or used at scale, and a company-wide rollout falls into that category.

The project is a demonstration desktop application built with Electron and powered by Claude and the Claude Agent SDK. Its purpose is to showcase AI-powered spreadsheet work: creating spreadsheets, analyzing them and manipulating them. Run it on your own machine to see how those capabilities fit together, and treat it as an example to study.